**Q: While iterating on the Browser Use Demo from Anthropic's claude-quickstarts repository, I'd like to skip the integration tests, and sometimes run only those. Is there a switch for that?**

The Browser Use Demo test suite uses pytest markers, labels attached to tests that the `-m` option filters on. Its README lists three marker commands:

```bash
# Run only integration tests
pytest -m integration

# Run tests excluding integration
pytest -m "not integration"

# Run async tests
pytest -m asyncio
```

For skipping the integration tests, use `pytest -m "not integration"`, with the expression in quotes as shown. The opposite selection is `pytest -m integration`. A third marker, `asyncio`, picks out the async tests.